A software developer at a logistics company has spent weeks polishing one long prompt for an internal assistant, and it has stopped getting better. She wants the assistant to do more than answer from that prompt, and her company runs its work on Azure. The on-demand webinar "Claude in Microsoft Foundry: Tool Integrations in Practice" is aimed at this point. Its premise is that "A single well-crafted prompt only gets an agent so far," and it shows how to take agents further with the tool integrations available for Claude in Microsoft Foundry hosted on Azure. The session builds workflows from scratch, so she can follow each step from an empty start. It also covers the setup choices that matter most and how to get them right from the beginning. The speakers are Amanda Wong of Applied AI at Anthropic and Haoran Cheng, a Product Manager at Microsoft.